The Unreal Reference Map, a file in the Zoom plugin within Anthropic's knowledge-work-plugins repository, includes a "Crawl Coverage Snapshot" that counts the Zoom pages captured for it. The snapshot recorded `6` docs pages on Zoom's Meeting SDK for Unreal and `1` API reference page. The single API reference page is described as a "single consolidated mapping page."